On Claude Opus 4.8, Claude Opus 4.7, Claude Opus 4.6 and Claude Sonnet 4.6, thinking is opt-in: a Messages API request without a `thinking` field gets none. All four accept the types `"adaptive"` and `"disabled"`. They split on `"enabled"`. Opus 4.8 and Opus 4.7 return a 400 error for it, whereas Opus 4.6 and Sonnet 4.6 still run it as extended thinking, which is deprecated. Turning thinking on looks the same for all four:

```json
{
  "model": "claude-opus-4-8",
  "thinking": {"type": "adaptive"}
}
```